**True or false: four claims about async tool loops on the Claude API**

*"Forwarding every log line as its own progress update keeps Claude best informed."* False as a practice. A progress update is a late `tool_result` with `"status": "running"`, and each one costs a request plus a response from Claude. Lines that arrive between requests should be collected into one block.

*"After I discard an empty response, I can add fresh output to the call's first running result."* False. If the last `user` message holds the first running result and the new result is also running, the block stays as it is, since output doesn't belong there. The output waits for the final result. There is a quicker route: send the request again, let Claude respond, and then send the output as a late result.

*"A send-to-user tool ensures that my app gets each report Claude writes."* False. That tool, which lets Claude message the user directly, and the recommended text for answering a `wait` call both improve the chances. Claude remains able to write text and go on to call `wait`. Teams on Claude Fable 5 should expect less help from the recommended text than the other models get.

*"On a message thread, replacing a tool result takes more than a follow-up request."* True. Earlier messages in a thread can't be changed by later requests. An application that needs to swap a result makes the edit in its own copy of the conversation and replays that copy in a new thread.